**From a local plugin folder to a release in Claude Code**

During development, an author can run a Claude Code plugin straight from its folder with `claude --plugin-dir ./my-plugin`, which loads it for a single session and needs no marketplace. Releasing it to other people through a marketplace takes more. The author gives the plugin a version, places it in a marketplace, and submits it for review. Together, those three steps are what Claude Code calls publishing a plugin. Versioned releases are one of the reasons to package skills, agents, hooks, or MCP servers as a plugin instead of leaving them standalone.